`anthropic.MessageNewParams` is the request type passed to `client.Messages.NewStreaming` in the Claude API Go SDK. A minimal streaming request fills three fields: `Model`, written as the plain string `"claude-opus-5-6"`, `MaxTokens`, set here to 64000, and `Messages`, a slice of `anthropic.MessageParam`.

```go
params := anthropic.MessageNewParams{
    Model:     "claude-opus-5-6",
    MaxTokens: 64000,
    Messages: []anthropic.MessageParam{
        anthropic.NewUserMessage(anthropic.NewTextBlock("Write a haiku")),
    },
}
```

The single message is a user message made by wrapping `anthropic.NewTextBlock` in `anthropic.NewUserMessage`.